Stamp collectors type awkward descriptions like "blue, crowned head, wavy cancel" into an identification app. The app then queries its own catalog and pastes matches into the prompt, and nobody can tell which entry an answer relied on.

Two Claude Platform inputs improve this. Vision lets Claude read and analyze images sent to it, so the collector's photo of the stamp can replace the typed description. Search results are content blocks that hold an application's own search results, each with a source and a title. When the catalog matches are passed in these blocks, Claude can cite them the same way it cites web search results, and a collector can see which catalog entry backs the identification.